Three kinds of stored row are kept from user-installed Claude Code mods (plugins that run code inside Claude Code) by default once the built-in guard has loaded: messages Claude Code adds for Claude, context from settings hooks, and a compaction's summary and boundary. Dropping the filter is no workaround, because an unfiltered `session.append` hook misses those rows too, with nothing in `/plugin` to say so. The filtered hooks that get skipped are `session.append{door=attachment}`, `session.append{door=hook-context}`, and `session.append{door=compaction}`, where `door` names the row kind.